Ines is a freelance developer making a Go utility that drafts product descriptions for a pottery studio. Her program already holds the API key in hand, and she wants to pass it directly to the object that will talk to Claude. She looks for a key-setting function under the main package name and doesn't see where it comes from.

In the Anthropic SDK for Go, the client is the object that sends requests to the Claude API, and `anthropic.NewClient(...)` creates it. Settings are passed to it as options. `option.WithAPIKey` belongs to a second package, `github.com/anthropics/anthropic-sdk-go/v2/option`, which needs its own import line:

```go
import (
	"github.com/anthropics/anthropic-sdk-go/v2"
	"github.com/anthropics/anthropic-sdk-go/v2/option"
)
```

Inside `main`, she then writes:

```go
client := anthropic.NewClient(
	option.WithAPIKey("my-anthropic-api-key"),
)
```

Ines replaces the placeholder string `"my-anthropic-api-key"` with her real key.